**Troubleshooting: an agent seems to have missed a teammate's message**

*Applies to:* the Python lead-and-helpers team on the Messages API in the Claude Cookbook recipe "Multi-agent teams under latency pressure and budgets", where an in-memory `Hub` object carries messages between agents.

**Check the call.** The client-side `send_message` tool needs both `recipient_ids` (an array of strings holding at least one id) and `content` (a string).

**Check whether the recipient was still running.** `Hub.post(sender, recipients, content)` skips any agent whose status is not "active" or "waiting", because a finished agent reads nothing. It returns the ids that did receive the message. The recipe compares that list with the requested ids and reports the rest to the sender as "not running".

**Look in the right place.** A delivered message is appended to the recipient's next tool result. `Hub.drain(name)` empties the inbox, resets the agent's event, and renders the contents this way:

```
[Messages received while you were working:]
<agent-message from="lead">
Stop the second search and report what you have.
</agent-message>
```

When the inbox holds nothing, `drain` returns an empty string and no header appears.

**A missing `wait_for_message` call is not the cause.** That tool, which takes no parameters, blocks until another agent sends a message or a helper finishes. Messages ride along on the result of any other tool call too, so a busy agent still receives them.

**A message delivered near the end of a helper's work still counts.** The helper reads whatever reached it while it worked before its final text goes to the lead's inbox, which preserves a late redirect from the lead.